Poster artwork at a print brokerage comes in huge files, and an agent uploads them to vendors' order pages. Its developer wonders whether those files, and the proofs the agent downloads, travel through the Claude API along with everything else.

With the browser use tool (`browser_toolset_20260801`), your application runs the browser. The browser session, the downloads and the uploaded files therefore stay in your environment. What does reach the API is whatever your code returns in tool results: screenshots, page text and tab state. That material counts as API request content. It follows the standard retention policy, or your zero data retention (ZDR) arrangement if you have one.

For the brokerage, the artwork file remains on its own machine, while a returned screenshot showing the poster preview is request content. The tool is ZDR eligible, with restrictions that apply to Covered Models.